**Q: One Carvana team apparently refused to use the company's in-house Slack bots. What happened with them once Claude Tag arrived?**

That was the wholesale platform team, and it went all in on Claude Tag, Anthropic's AI agent for Slack. The team had declined Carvana's homegrown bots because it was uncertain how long they would be supported, or whether another migration would soon follow. Alex Devkar, SVP of Engineering and Analytics at Carvana, explained the change in Anthropic's case study: "Once the team saw that Claude Tag had the capabilities and controls it needed, they were able to adopt with confidence." According to the case study, the wholesale platform team came to rely on Claude Tag in production, for example to trace a vehicle's status by running its VIN through Carvana's data warehouse.